Which thinking block was dropped, and was the cause an edited history or a model switch? A token count from the Claude API can't answer that, because it comes with no per-block report. The answer is in a Messages response: send the conversation with the beta header `anthropic-beta: thinking-binding-controls-2026-08-01` to a model that supports thinking, then read each entry's reason. `prefix_binding_mismatch` means earlier content changed, and `model_binding_mismatch` means this model can't read another model's blocks. Those entries live in `input_transformations`, the array that token counting omits.